Where do the refresh token, client ID, scope and token endpoint URL go when a PHP application stores an MCP server's OAuth credential in a Claude Managed Agents (beta) vault? They sit one level below `access_token` and `expires_at`, together with the client secret, which is nested further under `token_endpoint_auth`. The key that groups all five fields in an `mcp_oauth` credential's `auth` array is `refresh`.

```php
$refresh = [
    'refresh_token' => 'xoxe-1-...',
    'client_id' => '1234567890.0987654321',
    'scope' => 'channels:read chat:write',
    'token_endpoint' => 'https://slack.com/api/oauth.v2.access',
    'token_endpoint_auth' => ['type' => 'client_secret_post', 'client_secret' => 'abc123...'],
];
// In the auth array: 'refresh' => $refresh
```